A hiking-trail Q&A app on the Claude API has its final re-run funded, and what remains won't pay for every planned speed experiment. Its developer would like to jump to testing sets of changes switched on together. A measured latency search puts those last and spends in this order, stopping where the money runs out:

1. The single-request, log and count routes, caching first.
2. The quick first pass over the model configurations (model, effort and thinking setting).
3. The first full pass over the eval, the project's scored tasks, for configurations still in.
4. Their later passes.
5. Changes measured alone on the eval, ranked by expected saving.
6. The combinations.

The amount held back for the final re-run stays outside this list; the plan is cut before that reserve is.